"Remember to analyze every message for a violation" is a note in Anthropic's example prompt for batch content moderation with the Claude API, where several user messages share one prompt. It asks Claude to cover the entire batch. The note right after it concerns how many violations to report, and it sets no fixed count. Both appear in the prompt's closing list:

```
Important Notes:
- Remember to analyze every message for a violation.
- Select any number of violations that reasonably apply.
```